A traveler who wants to look over upcoming flights, hotels and activities in a conversation with Claude, and then correct or extend the itinerary, can do so through a plugin in the Claude marketplace. The plugin is Tineo, a travel-planning service for account holders. Edits made this way are recorded in the Tineo itinerary only, so nothing is booked, cancelled or changed with a travel provider.